The Extend plugin supports a two-stage way of working, according to its Claude marketplace listing. First, a user builds and tests reusable extractors, classifiers and workflows on real documents. Then the user runs them at scale in their Extend workspace. The listing's wording is: "Build and test reusable extractors, classifiers, and workflows on real documents, then run them at scale in your Extend workspace."